A worker that issues many concurrent Claude API requests through the async client of the Anthropic Python SDK runs on `httpx2` unless told otherwise. Moving it to `aiohttp` for improved async performance takes an install and a constructor argument. The install is:

```bash
pip install "anthropic[aiohttp]"
```

The argument is `http_client`, set to an instance of `DefaultAioHttpClient`:

```python
from anthropic import AsyncAnthropic, DefaultAioHttpClient


async def main() -> None:
    async with AsyncAnthropic(http_client=DefaultAioHttpClient()) as client:
        ...
```